Thinking blocks in earlier assistant turns need to go back to the Claude API untouched when the model has preserved thinking, as Claude Haiku 5.5, Claude Sonnet 5.5, Claude Opus 5.5 and Claude Fable 5.2 do. Return each assistant turn exactly as you received it. If the blocks are dropped, the request can fail or it can cost more output tokens. Turns kept after a compaction's summary are a special case with their own rules.